Contributors to a GitHub repository can add or alter the skills that a Claude Managed Agents (beta) agent receives once that repository is mounted on a session. The same is true of a compromised dependency or an external pull request that gets merged: anything able to commit can change `.claude/skills`. The platform loads the result at session start without review. Such a skill's instructions carry weight because session tools like `bash` and `web_fetch` give them real reach. Mount a repository only if you trust everyone and everything that can commit to it.